An IT generalist at a language school has added a campaign plugin to Claude for the admissions team, but the Poptin tools they expected are not showing up. He is unsure whether the address, the account or the sign-in method is wrong.

The plugin is Email Campaigns - Automations.app from the Claude marketplace. It is instruction-only, so adding it does not connect Poptin; that connection is made separately. Among its 14 skills is `connect-poptin-campaigns`, which connects or troubleshoots Poptin for campaign work.

The skill addresses each of his suspicions. It chooses the right MCP endpoint, account or REST authentication, and it diagnoses missing tools. That makes it the relevant skill in two situations: the first setup, when the school has no working link to Poptin yet, and later troubleshooting, when a connection is in place but tools are absent.